With a client and an environment in hand, a PHP developer new to Claude Managed Agents might reach straight for a session. One piece is still missing: every session runs against an agent that was created beforehand, and without that agent there is nothing to pass in the session's `agent` argument. The opening move of the integration is `$client->beta->agents->create()`, which returns the agent and its ID. Only after that does `$client->beta->sessions->create` come into play. Both methods live under the SDK's `beta` property. In production the agent is created once during setup, and its stored ID serves all later sessions.